**Scope of an IAM role**

IAM roles are project-wide on Claude Models on Google Cloud (Anthropic managed), where Google Cloud IAM governs access to Claude Managed Agents (beta). A role applies to every workspace in the Google Cloud project and does not narrow access to one of them. Adding a second workspace to a project therefore creates no IAM boundary between the two. Vaults, which hold the credentials that agents use, and workloads with different trust levels belong in separate Google Cloud projects instead.